Two teammates at an insurance-claims summarizer open the same Claude Console page side by side. One sees a link status beside every agency's name and a way to disconnect it; the other sees neither and suspects a browser bug.

Their roles explain the gap. On the User profiles page, used to manage customers in Claude Platform OAuth linked billing (beta), only members with the Admin role see link statuses and the **Unlink** action. For an Admin, each user profile shows one of three labels:

- **Linked**: the profile has an active connection, the record tying the customer's Claude organization to it.
- **Unlinked**: its connection has ended.
- **Not linked**: it has never been linked.

The second teammate lacks the Admin role, so she needs that role or an Admin colleague to look up an agency's status or unlink it.